Sending Claude Code metrics and logs to a company's own OpenTelemetry collector takes an address, credentials and an exporter choice. The ROI guide in anthropics/claude-code-monitoring-guide fills these in with a placeholder collector URL on port 4317, the header `"Authorization": "Bearer ${OTEL_TOKEN}"`, and `"otlp"` for both exporters, alongside `"enabled": true`. Together they form its example `managed-settings.json`:

```json
{
  "telemetry": {
    "enabled": true,
    "endpoint": "https://your-otel-collector.company.com:4317",
    "headers": {
      "Authorization": "Bearer ${OTEL_TOKEN}"
    }
  },
  "exporters": {
    "metrics": "otlp",
    "logs": "otlp"
  }
}
```